**I uploaded our whole marketplace folder to a web server and pointed Claude Code at the `marketplace.json` URL. The plugins use relative paths and won't install. What's wrong?**

A URL marketplace in Claude Code downloads only the `marketplace.json` file. Claude Code doesn't fetch plugin files by relative path from that server, so having the plugin folders next to the JSON file doesn't help.

There are two fixes. You can keep the URL marketplace and give each plugin a plugin source other than a relative path, such as an archive URL, which can be on the same host. Or, if you want to keep the relative paths, use a Git-based marketplace instead.